**The agent loop in Claude Managed Agents**

The agent loop in Claude Managed Agents (beta) runs on Anthropic's servers. Three things that you set limit it: the tool set, the permission policies, and the budget. A budget's amount is given in cents, so "500" is $5. The loop is one of three parts that Managed Agents keeps outside the sandbox by design. The other two are session history and vault secrets.